**One noun, two APIs: people and groups in Claude Enterprise**

Members and groups show up under both Admin API user management and the Compliance API. The scopes on an Enterprise Admin API key differ considerably between the two, even when the records sound alike.

| You want to | Admin API user management | Compliance API (must be on) |
|---|---|---|
| See the people | `read:members` lists and looks up members and invites | `read:compliance_user_data` reads organization users |
| See roles | `read:members` reads roles and their permissions | `read:compliance_org_data` reads roles as organization metadata |
| See groups | `read:rbac_groups` reads groups | `read:compliance_org_data` reads groups as organization metadata |
| See who is in a group | `read:rbac_groups` | `read:compliance_user_data` reads group members |

What else arrives with each scope is the larger difference. A key given `read:compliance_user_data` for a group roster can also read members' chats, files, projects, artifacts, and session transcripts, plus user preferences (beta). A key given `read:compliance_org_data` also reads organization names and types, effective settings, and security posture, and may call every Plugins API `GET` endpoint and every Connectors API `GET` endpoint (beta).

Changes to membership are made with user management scopes, and members and groups are scoped separately there. `write:members` changes member roles, removes members, creates and withdraws invites, and signs members out everywhere (beta). `write:rbac_groups` creates, renames, and deletes groups and adds or removes their members.

For a job that only prints who belongs to which group, `read:rbac_groups` answers the question, and it is not subject to the condition that the Compliance API be on.